**My notes say to set `coworkSessionRetentionDays` for task retention in Claude Desktop, but I can't find that name in the key list. Was it renamed?**

Yes. `coworkSessionRetentionDays` was the name before version 19.28495.0 of Claude Desktop on 3P. The current name is `taskSessionRetentionDays`, shown in the app as "Task retention period".

It is one of four managed-configuration keys for session retention, all in the Limits category. The other three are `chatSessionRetentionDays` ("Chat retention period"), `codeSessionRetentionDays` ("Code retention period") and `codeSessionRetentionIncludeSshAndWsl` ("Delete idle SSH and WSL Code sessions"). Chats, tasks and Code sessions each have their own retention period key. All four keys also work with the Admin Console.